`anthropic_beta_environment` is a data source in the Anthropic Terraform provider. It reads what its reference page calls a "Unified Environment resource for both cloud and self-hosted environments", so the same data source serves either kind of environment. The provider, which manages an Anthropic organization and Claude Managed Agents resources as code, is in public beta, and Anthropic warns that breaking changes may require configuration updates. `terraform init` installs it from the Terraform Registry for configurations that use this address:

```hcl
source = "anthropics/anthropic"
```